**Q: Website Auditor plugin for Claude: what do I get back from it?**

Its Claude marketplace listing names four kinds of output:

- **An AI-visibility score.** AI visibility refers to how a website shows up in AI assistants, which for this plugin are ChatGPT, Perplexity, Claude and Gemini.
- **What changed over time.**
- **Competitor comparisons.**
- **Specific fixes.**

Website Auditor's work spans both the AI assistant checks and a standard technical audit of SEO, security headers, broken links and performance. To see how a report is laid out before subscribing, call the plugin's `get_sample_audit` tool, which returns a complete sample report in the exact shape that a real audit returns.